Including an entire large document in a prompt to Claude carries costs even when the text fits under Claude's hard limit on how much it can process. Claude becomes less effective with very long prompts. Bigger prompts also cost more money and take more time to process. Retrieval Augmented Generation (RAG), which includes only the relevant sections of a document, is the alternative approach.